Marek, a public health analyst, is about to send Claude a journal article and ask whether its statistics are correct. He has only the article itself open on his screen.

He needs one more thing first. To verify a paper's statistics in Claude.ai, he must supply two inputs: the published manuscript, for example as a PDF, and the underlying raw or supplementary data files, for example as XLSX spreadsheets. Verification means that Claude extracts each statistical claim from the manuscript and reruns the analysis on the data, so the manuscript gives the claims and the data files give the material to test them against. Marek downloads the authors' supplementary spreadsheet and adds both files to the conversation, which lets Claude check how thoroughly the analysis supports the conclusions.